**Customer-held buckets in Enterprise Frontier Safeguards**

A customer-held bucket in Enterprise Frontier Safeguards (EFS) on Claude Platform is an Amazon S3 or Google Cloud Storage bucket that belongs to one of your customers rather than to your organization. The work is divided between two parties. Your organization registers the bucket, while the customer creates the bucket and any encryption key that goes with the arrangement. Once the bucket is connected, your organization links a workspace to that customer.